Anthropic's structured approach to AI transformation in retail, set out in "The enterprise AI transformation guide for retail," has three steps in a fixed numbered order:

1. Lay the foundation with stakeholder alignment and governance.
2. Launch strategic pilots designed for quick, impactful wins.
3. Scale what works while building organizational capability.

The guide says it covers essential elements for transformation success at each step of the way.